A team running a customer support assistant for a furniture retailer has collected a dozen suspicious spots where their code changes earlier parts of a conversation, and their notes just say "might be a problem." They target Claude Fable 5.2, a model with preserved thinking: each `thinking` block's `signature` records the `system` prompt, `tools` and messages before it, and an edit to those invalidates the block.

Each edit deserves a record with four parts:

- the cause in the Claude API's words (the `pattern`)
- the site in the code
- the traffic class it occurs on
- whether it is deliberate or accidental

A compaction the product relies on is deliberate, as is a user-invoked reset that starts a new conversation. A timestamp nobody needed in the system prompt is accidental, as is a plugin landing inline on request 2. That label determines how the edit gets fixed.